**Q: Which context management strategies does the `anthropic_models` data source report on?**

Three: `clear_thinking_20251015`, `clear_tool_uses_20250919` and `compact_20260112`. In the Anthropic Terraform provider (`anthropics/anthropic`), the `anthropic_models` data source describes context management support and available strategies under `items.capabilities.context_management`. That object has four read-only attributes:

- `supported`, a Boolean that says whether the model supports context management
- `clear_thinking_20251015`, a nested attribute for that strategy
- `clear_tool_uses_20250919`, a nested attribute for that strategy
- `compact_20260112`, a nested attribute for that strategy

The date-like suffix is part of each attribute name and has to be written exactly. The provider is in public beta, and Anthropic warns that breaking changes may require updates to your configuration.